**With the Dragonboat plugin for Claude, do I only find out what a roadmap change affects after I've made it?**

No. Dragonboat's listing in the Claude marketplace describes the opposite order. Under products and roadmaps, it says teams can "plan roadmaps, with scenarios and ripple effects shown before you commit." Scenarios and ripple effects, the knock-on consequences of a plan, are displayed during planning, and the commitment comes afterward. Roadmap planning is one of five areas that the listing describes for the plugin, alongside strategy and steering, insights and feedback, delivery, and outcomes.